**Worked example: switching from global to multi-region (Python SDK and cURL)**

An application calls Claude Models on Google Cloud (Google managed), Google's Agent Platform offering, from a Python service and a cURL script. Both use the global endpoint. This example moves them to a multi-region endpoint, the middle option among the three types (global, multi-region and regional).

**What changes in routing.** A multi-region endpoint sends requests to any region within the United States or within the European Union. It is intended for data residency inside a broad geography, with better availability than a single region provides.

**Python.** The region value passed to the client picks the endpoint type:

```python
from anthropic import AnthropicVertex

project_id = "MY_PROJECT_ID"
region = "us"  # Multi-region identifier: "us" or "eu"

client = AnthropicVertex(project_id=project_id, region=region)
```

Setting `region = "eu"` targets the European Union instead.

**cURL.** The script has no client object, so two parts of the URL must reflect the endpoint type: the host and the `locations` segment. The host changes from `aiplatform.googleapis.com` to `aiplatform.us.rep.googleapis.com` for the US, or to `aiplatform.eu.rep.googleapis.com` for the EU.

**Cost.** With Claude 4.5 or a later model, the price rises 10 percent over global, so usage that cost $100 now costs $110. Regional endpoints carry the same premium on those models, where it reflects infrastructure costs for dedicated regional capacity.

**Purchasing.** Pay-as-you-go traffic keeps working, because every endpoint type takes it. For provisioned throughput, the model's own page in Google Cloud's documentation lists which endpoint types offer it.